**Q: My comparison table from Claude in Chrome came out enormous, with specs I don't care about. How do I keep it smaller?**

Name the specs that matter to you at the start. If you don't, Claude in Chrome pulls everything it finds on the product pages, and that can make the table wider than you need, which is worth heading off when you are comparing several products. For laptops, you could add this line to your request: "I care most about: processor, RAM, storage, screen size, battery life, and weight. Let me know which one wins on each category." For a different kind of product, list your own priorities in the same way.